**One `user.interrupt` per session should be enough cleanup after an unpause, yes? (Self-hosted Claude Managed Agents.)**

Not always. An interrupt closes open tool calls, but the agent can then answer an earlier message and call tools. As an administrator, loop over every session that hasn't ended, including sessions of unpaused coordinators that use the agent:

1. Send a `user.interrupt` event by itself.
2. Wait a few seconds, read the session's status, and list its events with `order` (`Order` in C# and Go) set to `desc`, newest first.
3. Repeat until the session is `idle` and no `session.thread_status_running` event is newer than your last interrupt.

Also stop if the session is `idle` and its newest `session.status_idle` event has a `stop_reason.type` of `budget_reached`.